**Timeout, Non-200 status, Unparseable response and Signing secret required**

These labels are **Test connection** failures in Claude Enterprise Inference hooks. "Timeout" means the AI security server returned no verdict within the timeout. "Non-200 status" means it replied with something other than HTTP 200, and redirects fall here because they aren't followed and count as failures. "Unparseable response" means a reply came but its body isn't a valid verdict. "Signing secret required" means the organization has no signing secret: click **Generate secret** under **Request signing**, then test again.